**Why a `CLAUDE.md` in an added directory is not picked up**

Passing a folder to Claude Code with `--add-dir` does not, by default, bring along its memory files. If that folder contains a `CLAUDE.md`, a `.claude/CLAUDE.md`, rule files matching `.claude/rules/*.md`, or a `CLAUDE.local.md`, all of them stay unloaded until you opt in. The opt-in is the environment variable `CLAUDE_CODE_ADDITIONAL_DIRECTORIES_CLAUDE_MD` with the value `1`, which you can keep in a settings file:

```json
{
  "env": {
    "CLAUDE_CODE_ADDITIONAL_DIRECTORIES_CLAUDE_MD": "1"
  }
}
```